**Under what conditions does an update to a Claude Tag Bundle credential need the secret included?**

There are two. An Update Bundle Credential request in the beta Claude Tag API must carry the secret when the change lets the credential match requests that it did not match before. It must also carry the secret when the change alters a setting in `auth`, the field that describes how the credential authenticates. Either condition is enough. The request is `POST /v1/organizations/claude_tag/bundles/{bundle_id}/credentials/{credential_id}`. No response from these endpoints returns the secret, so you need your own copy of it to make either kind of change.